# Three "file not found" errors compared: Zoom Video SDK for Linux

A Zoom Video SDK project on Linux can fail in three ways that all amount to a file not being found. The build-errors guide in the Zoom plugin, a partner-built Claude plugin kept in Anthropic's knowledge-work-plugins repository, classes two of them as header include errors and one as a runtime error.

| Message | Group | What to change |
|---|---|---|
| `zoom_video_sdk_api.h: No such file or directory` | Header include | `include_directories` |
| `helpers/zoom_video_sdk_*.h: No such file` | Header include | `include_directories` |
| `libvideosdk.so: cannot open shared object file` | Runtime | `LD_LIBRARY_PATH` or RPATH |

The two header errors share a solution. Both are cleared by listing the `include` folder and its `zoom_video_sdk` subfolder in CMake. For the `helpers/` message, the guide explains why the subfolder is there: it is the path that the `helpers/` relative includes need.

```cmake
include_directories(
    ${CMAKE_SOURCE_DIR}/include
    ${CMAKE_SOURCE_DIR}/include/zoom_video_sdk
)
```

The third error concerns the SDK's shared library, which has to be found when the program runs, and the guide offers two alternatives. The first extends `LD_LIBRARY_PATH`, the environment variable that lists folders the loader searches, with the SDK library folder:

```bash
export LD_LIBRARY_PATH=$LD_LIBRARY_PATH:/path/to/lib/zoom_video_sdk
```

The second sets RPATH, a library search path recorded in the built program. Both `BUILD_RPATH` and `INSTALL_RPATH` receive the same folder:

```cmake
set_target_properties(${PROJECT_NAME} PROPERTIES
    BUILD_RPATH "${CMAKE_SOURCE_DIR}/lib/zoom_video_sdk"
    INSTALL_RPATH "${CMAKE_SOURCE_DIR}/lib/zoom_video_sdk"
)
```